Grey ticks turn green in a moving company's quoting app once the agent has taken in what the dispatcher sent. The rule behind them reads "first time seen means waiting, second time seen means done." Messages turn green, while truck-availability results stay grey forever.

Counting sightings is the wrong test for Claude Managed Agents events. A `user.message` is typically seen with `processed_at` equal to `null` while queued and then again with a timestamp. But `user.define_outcome`, `user.custom_tool_result` and `user.tool_result` are processed on receipt, so their first sighting already has the timestamp. A pending-to-acknowledged display that assumes an initial `null` never clears for them.

The tick should follow the field's value, and a populated `processed_at` counts as acknowledged at once. In TypeScript, with the app's own handlers:

```ts
if (event.processed_at == null) onQueued(event.id)
else onProcessed(event.id, event.processed_at)
```